**Different results in a private chat and in a channel**

Darnell, a financial analyst, notices that when he messages `@Claude` privately in Slack it reaches the tools he linked himself, which isn't how it behaves by default in the team channel. He asks his administrator whether something is misconfigured.

Nothing is. Claude Tag's identity depends on where it is messaged. In a one-to-one direct message between `@Claude` and a user who has connected a Claude account, the session runs on that individual's own claude.ai account, with their personal connectors. In channels, and in group DMs that include Claude, it acts with its own service accounts instead.

Darnell has connected his Claude account, so his DMs use his connectors. If the company wants everyone working with Claude outside one-to-one chats, an organization Owner can turn off DMs for the whole organization.